When Anthropic holds encrypted copies of a Claude workspace's prompts and responses, that workspace is using Anthropic-managed storage. Encryption of those copies does not change the fact that Anthropic stores them. For that reason the workspace falls outside the beta Zero Data Retention offering that relies on storage the customer owns, named Enterprise Frontier Safeguards (EFS).